**`browser_toolset_20260801`: the browser use tool on Claude Sonnet 5**

`browser_toolset_20260801` is the identifier of the browser use tool, which is intended for tasks inside webpages. Claude Sonnet 5 supports it. The browser use tool is offered in addition to computer use, which Claude Sonnet 5 supports under separate identifiers, `computer_toolset_20260801` and `computer_20251124`. The two toolset names end in the same `20260801` suffix and differ in the prefix, `browser` or `computer`.